A Claude Slides deck, which you edit inside Claude, and a PowerPoint file are two different results of asking Claude for a presentation. If you got a PowerPoint file but wanted the editable deck, ask Claude: "Make this a Slides deck." Should that fail, check that you can start a deck under Artifacts > Make something new. In the reverse case, where you wanted PowerPoint and got a deck in Claude, ask for "a .pptx" by name, or open the deck and use Download.